The change request at a golf-course booking company is one line long: add our own encryption key to Claude Enterprise on Friday. The developer reviewing it knows that marketing, support, and engineering each lean on different Claude features, a few of them labeled beta.

She asks for a step before Friday. Setting up customer-managed encryption keys (CMEK), which place Claude data under the organization's key, turns some features off and changes others. Claude in Slack declines requests, for example, and artifacts can't be shared publicly. The list of such changes should be reviewed with the team before setup.

Two cautions go into the request. The list is not exhaustive, so a feature's absence from it proves nothing. And beta and research preview features might not be covered by CMEK and can break in CMEK organizations.